**Exact sequence for restarting stopped autoscaled servers?**

*Self-hosted Claude Managed Agents, Kubernetes, autoscaling on, servers stopped for an upgrade. What flags, what order, and what if the first attempt fails?*

First, run the server's usual `helm upgrade` command with these options added:

```bash
--set server.autoscaling.enabled=false --set server.replicas=2
```

If that run fails, keep both options when you retry. Wait until the servers are ready, then run the same `helm upgrade` command without the two options to turn autoscaling back on. Expect the number of servers to drop briefly to one at that point. The same sequence applies when you stopped the servers for a rollback or a restore, because the usual command alone leaves them at zero replicas.